**Saving comes last when a platform changes buckets**

An admin saves the new bucket only after three earlier jobs are done. First, the current bucket's open Safety Cases, raised when automated review finds possible misuse, get responses and close. Next, `main.tf` gains a second module block and output under new names, and the Terraform commands are rerun. Third, the new bucket's notifications are set up. Even after the save, previously stored data means Anthropic needs the former bucket, so it must function until it expires. That is bucket replacement in Enterprise Frontier Safeguards (beta) on Claude Models on Google Cloud (Google managed).